**Q: As I remember it, disabling auto mode in Claude Code only affects new sessions, and anyone already in auto mode keeps it until they quit. Still right?**

That was true before Claude Code v2.1.251, when a running session kept auto mode until it ended. From v2.1.251, a session already running in auto mode leaves it when the `disableAutoMode` setting reaches that session from an admin-deployed source. The session then shows this message:

```
auto mode disabled by settings
```

Auto mode is the permission mode in which a classifier model reviews actions in place of the user, and administrators turn it off by setting `disableAutoMode` to `"disable"` in managed settings. The running session changes mode once the setting arrives from that admin-deployed source.